# How to turn on the Compliance API with curl

This procedure enables the Compliance API for an organization on the Claude API. It uses the Update Compliance Settings endpoint, `POST /v1/organizations/compliance_settings`, which updates the organization's Compliance Settings.

**Step 1. Set your key.** Put your API key in the `ANTHROPIC_API_KEY` environment variable. The command below passes it as a bearer token.

**Step 2. Send the request.**

```bash
curl https://api.anthropic.com/v1/organizations/compliance_settings \
    -H 'Content-Type: application/json' \
    -H 'anthropic-version: 2026-10-21' \
    -H "Authorization: Bearer $ANTHROPIC_API_KEY" \
    -d '{
          "state": {
            "type": "enabled"
          }
        }'
```

The `anthropic-version` header is optional for this endpoint. The `state` body parameter, of type `ComplianceSettingsStateParam`, is the desired state. It accepts the object `{"type": "enabled"}` or `{"type": "disabled"}`, and it also accepts the plain strings `"enabled"` and `"disabled"` as shorthand, so `{"state": "enabled"}` is an equivalent body.

**Step 3. Read the response.** A 200 response carries an `OrganizationComplianceSettings` object:

```json
{
  "state": {
    "type": "enabled"
  },
  "type": "compliance_settings"
}
```

Whichever form the request used, `state` comes back in the canonical object form. Check `state.type` for the value.

**Result.** With `state` set to `enabled`, the Compliance API is on and the capture of organization activity events begins.